**Q: Which plans get Claude Tag in shared Slack channels?**

Team and Enterprise. The Claude changelog entry of October 14, 2026, which announced beta support for Claude Tag in Slack Connect channels (Slack channels shared with another organization), lists those two account types. The same entry gives Slack as the surface and files the change under the department "IT and admins". On those accounts the capability still starts switched off, and an Owner or a Claude Tag admin is the one who can let Claude answer in a Slack Connect channel.